**Reporting the screen and the pointer to Claude from TypeScript**

When your desktop agent needs to show Claude the screen, return `{ data, mediaType: "image/png" }`, where `data` holds the base64 PNG. When it needs to say where the pointer is, return `{ x, y }`. Those values come from the `screenshot` and `cursor_position` methods of a `BetaAbstractComputerToolset20260801` subclass, the beta computer use toolset in the Anthropic TypeScript SDK. Both follow the shape every tool shares, `protected override async name(ctx, input)`, written as a class method and never as an arrow-function field.

```typescript
protected override async cursor_position(
  ctx: BetaToolsetCallContext,
  input: BetaComputerCursorPositionInput
): Promise<BetaComputerCursorPositionResult> {
  const { x, y } = await this.display.cursor(); // display: your own wrapper
  return { x, y };
}
```